**No Python in the default Kubernetes sandbox**

A task that depends on Python or Git finds neither in the sandbox image that Anthropic publishes for self-hosted Claude Managed Agents (beta) on Kubernetes. That image is Alpine Linux, and its tools are the `ant` CLI, `jq`, `curl` and `bash`. The agent cannot fill the gap during the session, since it runs without root privileges and the root filesystem is read-only. Adding tools means building your own images. These conditions come from the `cma-sandboxes` Helm chart, which starts one pod per session.